**Options for giving Claude Fable 5.1 a closer look at images: how many, and how do they rank?**

There are two. The stronger one runs Claude Fable 5.1 as an agent with access to a container where the raw images or videos are stored, with basic image-processing libraries installed. That arrangement delivers the full benefit of iterative analyzing, cropping and visual checking on complex inputs such as dense charts.

The lighter one is a standalone image-cropping tool, which returns a chosen region of an image cropped and enlarged. It still improves how closely the model can examine details, and it is the option to pick when operating a container is more overhead than your project can take on.